**Q:** I'm debugging a Claude Managed Agents session and just want a printout of what has happened in it. Holding a live connection open seems like overkill for that. What's the one-shot way in Python?

**A:** Use the list method on the session's events, which lives under `client.beta` in the Anthropic Python SDK. Pass the session ID and loop over the `data` attribute of the response. Every event carries a `type` and an `id`:

```python
import anthropic

client = anthropic.Anthropic()

events = client.beta.sessions.events.list(session_id=session.id)
for event in events.data:
    print(f"{event.type}: {event.id}")
```

The same call is how you poll a session: repeat it whenever you want to check again. Prefer it over raw `requests` or `httpx` calls, whose timeouts apply per chunk and don't cap the total duration of a call.